A `thread_id` of `null` in a Claude Tag session's `slack` field means the session belongs to a whole Slack channel or direct message. Such a session doesn't name any thread, yet it can hold messages from the threads there and answer in them. Clearing a thread's messages from it means deleting that session too, which deletes its work in every thread. Deletion uses the Compliance API's beta endpoint, available on the Enterprise plan with the API enabled.